**Pre-send checklist for a Claude API agent loop**

Run these checks on each outgoing request when your agent uses a Claude model with preserved thinking. Content that has been sent should stay as it is, since later edits can invalidate the thinking after them and lead to a 400 error. The cheap moment to adjust anything is before its first send.

**1. Is each new tool result already at its final size?** Trim long output and downscale images now. If your code later clears, shortens, or re-encodes a result or image it has sent, the thinking that came after becomes invalid.

**2. Did the user type something while Claude was busy?** Attach it before sending, as a text block following the last `tool_result` block:

```json
{
  "role": "user",
  "content": [
    { "type": "tool_result", "tool_use_id": "toolu_01", "content": "2 failed, 48 passed" },
    { "type": "text", "text": "Look at the login test first." }
  ]
}
```

**3. Is that message allowed to hold text?** It isn't in two cases: the turn also called a server tool that has no result yet, or the turn used programmatic tool calling. The message must then consist of `tool_result` blocks alone. Queue the user's text and add it to the next user message.

**4. Does `tools` contain something that isn't deferred?** The flag `defer_loading: true` keeps a tool out of Claude's context until a message or tool search result refers to it. A request in which every tool has the flag can get a 400 error that names `defer_loading`. Declare at least one tool without it.